# Worked example: a scheduled Python job that signs its way into an MCP server

A nightly job needs the tool list of a Model Context Protocol (MCP) server at `https://mcp.example.com/mcp`. Nobody is present to log in, so the job uses the MCP OAuth Client Credentials extension with a JWT assertion, a token that the client signs with its private key. The official Python SDK installs with `pip install mcp`; the TypeScript counterpart installs with `npm install @modelcontextprotocol/client`.

```python
import asyncio
from pathlib import Path

import httpx2

from mcp import Client
from mcp.client.auth.extensions.client_credentials import (
    PrivateKeyJWTOAuthProvider,
    SignedJWTParameters,
)
from mcp.client.streamable_http import streamable_http_client
from mcp.shared.auth import OAuthClientInformationFull, OAuthToken


class InMemoryTokenStorage:
    def __init__(self) -> None:
        self.tokens: OAuthToken | None = None
        self.client_info: OAuthClientInformationFull | None = None

    async def get_tokens(self) -> OAuthToken | None:
        return self.tokens

    async def set_tokens(self, tokens: OAuthToken) -> None:
        self.tokens = tokens

    async def get_client_info(self) -> OAuthClientInformationFull | None:
        return self.client_info

    async def set_client_info(self, client_info: OAuthClientInformationFull) -> None:
        self.client_info = client_info


jwt_params = SignedJWTParameters(
    issuer="my-service",
    subject="my-service",
    signing_key=Path("private_key.pem").read_text(),
    signing_algorithm="RS256",
    lifetime_seconds=300,
)

provider = PrivateKeyJWTOAuthProvider(
    server_url="https://mcp.example.com/mcp",
    storage=InMemoryTokenStorage(),
    client_id="my-service",
    assertion_provider=jwt_params.create_assertion_provider(),
    scope="read write",
    issuer="https://auth.example.com",
)


async def main() -> None:
    async with httpx2.AsyncClient(auth=provider) as http_client:
        transport = streamable_http_client(
            "https://mcp.example.com/mcp",
            http_client=http_client,
        )
        async with Client(transport) as client:
            tools = await client.list_tools()
            print("Available tools:", [t.name for t in tools.tools])


if __name__ == "__main__":
    asyncio.run(main())
```

Three pieces do the work. `InMemoryTokenStorage` is written by the job's author and passed as `storage`; it supplies four async methods, `get_tokens`, `set_tokens`, `get_client_info` and `set_client_info`, typed with `OAuthToken` and `OAuthClientInformationFull` from `mcp.shared.auth`.

`SignedJWTParameters` describes the assertion, and its `create_assertion_provider()` result goes to `PrivateKeyJWTOAuthProvider` as `assertion_provider`. The name `issuer` appears twice with different meanings: in the JWT parameters it holds the client ID, `my-service`, while in the provider it names the authorization server.

Finally, the provider becomes the `auth` argument of `httpx2.AsyncClient`. That HTTP client goes to `streamable_http_client` as `http_client`, and the resulting transport goes to `Client`.